Read `mount_path` on a session's memory store resource to learn where that store shows up on disk in a self-hosted Claude Managed Agents (beta) sandbox. The API fills the field with a full path to the store's local copy, for example `/mnt/memory/user-preferences/`. Every attached store gets a directory of its own following the pattern `/mnt/memory/<store>/`. SDK spellings vary: Java and PHP expose the field as `mountPath`, while C# and Go expose it as `MountPath`.